Amazon Bedrock Mantle is one of the inference providers that Claude Desktop on third-party (3P) can be configured to use. Its model inference host is `bedrock-mantle.<region>.api.aws`, with the region filled in, and conversation content goes there. If `inferenceBedrockBaseUrl` is set, the host of that URL replaces the default. Whichever host is in effect has to be allowed on the corporate perimeter firewall.